A podcast producer's Go app should let Claude look up a guest's recent work online. The developer finds the right type but stalls on its name and type fields, unsure which strings to fill in.

Nothing needs filling in here. Anthropic-defined tools, the ready-made tools such as web search, appear in the Anthropic Go SDK as structs with version-suffixed names ending in `Param`, for example `WebSearchTool20260318Param`. Their `Name` and `Type` fields are `constant.*` types whose zero value marshals correctly, so an empty `{}` literal is enough. Each struct is wrapped in `ToolUnionParam` through the matching `Of*` field:

```go
Tools: []anthropic.ToolUnionParam{
    {OfWebSearchTool20260318: &anthropic.WebSearchTool20260318Param{}},
},
```

The tool-search params, `ToolSearchToolRegex20251119Param` and `ToolSearchToolBm25_20251119Param`, do not follow this rule. Their `Type` is a string enum that has to be set explicitly.